During a code walkthrough of an open-source form-filling assistant, someone asks the maintainer whether the Google Cloud deployment option comes with any arrangement from Anthropic for US health data. The assistant targets Claude Models on Google Cloud (Anthropic managed), and the maintainer wants to answer accurately.

HIPAA readiness is available on that platform. It is the arrangement under which data can be retained with safeguards that protect PHI (protected health information). Its requirements are documented specifically as HIPAA readiness on Claude Models on Google Cloud (Anthropic managed), so those are the ones to read.

The maintainer adds two cautions. A feature that is not HIPAA eligible stays outside HIPAA readiness even if the request succeeds, so PHI must not go through it. The answer also does not carry over to the Google managed variant, where the cloud provider is the data processor.